**Troubleshooting: a local stdio MCP server won't add or start in Claude Code**

A stdio server is a Model Context Protocol (MCP) server that Claude Code runs as a local process. The command to add one has this form:

```bash
claude mcp add [options] <name> -- <command> [args...]
```

Three mistakes are worth checking first.

**Symptom: Claude Code treats a server flag such as `--port` as its own option.**
The double dash is missing. The `--` marks where Claude Code's options (`--transport`, `--env`, `--scope`) end and the server's command begins, and everything after it reaches the server untouched. Without it, Claude Code tries to parse the server's flags itself. This version runs `python server.py --port 8080` with `KEY=value` in the environment:

```bash
claude mcp add --env KEY=value --transport stdio myserver -- python server.py --port 8080
```

**Symptom: the CLI rejects the server name.**
Look at what precedes the name. Because `--env` takes multiple `KEY=value` pairs, a name that follows it directly is read as one more pair and rejected. Put at least one other option in between, as `--transport stdio` does here:

```bash
claude mcp add --env AIRTABLE_API_KEY=YOUR_KEY --transport stdio airtable \
  -- npx -y airtable-mcp-server
```

**Symptom: `${CLAUDE_PROJECT_DIR}` doesn't work in `command` or `args`.**
Claude Code sets `CLAUDE_PROJECT_DIR` in the spawned server's environment, not in its own. A `${VAR}` expansion in a project-scoped `.mcp.json` entry, or in a local- or user-scoped entry in `~/.claude.json`, therefore needs a default such as `${CLAUDE_PROJECT_DIR:-.}`. MCP configurations that a plugin provides are the exception: they substitute `${CLAUDE_PROJECT_DIR}` directly and need no default.